**Q: I want a person to sign off before anything changes in our calendar. Claude talks to it over MCP through the Messages API. What setup is advised?**

Use a denylist on the write and destructive tools. That is the recommended pattern in the beta MCP connector both for a human confirmation step ahead of state changes and for read-only assistants. In the `mcp_toolset` entry of your `tools` array, leave the default alone so tools stay on, and disable the risky ones by name under `configs`:

```json
{
  "type": "mcp_toolset",
  "mcp_server_name": "google-calendar-mcp",
  "configs": {
    "delete_all_events": {"enabled": false},
    "share_calendar_publicly": {"enabled": false}
  }
}
```

Here `delete_all_events` and `share_calendar_publicly` are off. Any tool you did not name remains enabled, so include every write or destructive tool the server offers.